**Q: What problems is the Matt Pocock's Skills plugin meant to solve?**

Its Claude marketplace listing names four, which it calls the core failure modes of working with AI agents. They are misalignment, verbosity, non-functional code and architectural decay. The plugin is a set of 21 composable agent skills, and the listing pairs each failure mode with a remedy drawn from them. Misalignment is met with grilling, verbosity with building domain language, non-functional code with test-driven development and structured debugging loops, and architectural decay with specs, architecture review and codebase design skills. The count of four and the names are the listing's own framing.